A doctoral student in mathematics works on encryption schemes. She has read about AI finding bugs in ordinary programs and wonders whether anyone has turned a model on the algorithms themselves.

Anthropic reported such work in an article dated July 28, 2026, titled "Discovering cryptographic weaknesses with Claude." It said that Anthropic researchers had found weaknesses in cryptographic algorithms using Claude Mythos Preview. The model name belongs in any citation, because the finding is tied to that particular model. Anthropic had earlier described Claude Mythos Preview as "strikingly capable at computer security tasks" in its April 7, 2026 article on testing the model's cybersecurity capabilities. The July article is the one that deals with her own field of cryptography.